One Enter instead of three is what it takes to view a configured hook as of Claude Code 2.1.286. The saving comes from a new opening screen, which puts the user's configured hooks into a single list and groups them by event. The slash command that opens this list is:

```
/hooks
```